After a prompt has proved itself on a project in Claude Code, the next step is making it repeatable. Two things are worth keeping: the prompt itself, and the conventions Claude picked up along the way. The prompt gets saved as a skill, which teammates can run as a `/command`. The conventions go into CLAUDE.md, so that Claude doesn't have to relearn them in later sessions.